A QA engineer moves a freshly built meeting client to a test machine. It starts, tries to bring up the Zoom library, and gets back a vague complaint about something going wrong internally.

The call is `InitSDK` in the Zoom Meeting SDK for Windows, and the code is `SDKERR_INTERNAL_ERROR`. The Zoom plugin's Windows reference, in Anthropic's knowledge-work-plugins repository, gives two causes: invalid SDK initialization parameters or missing DLLs. Its fix has three checks. First, all SDK DLLs must be in the same directory as the .exe. Second, the values in `InitParam`, the structure that holds initialization settings such as language, logging and raw data options, must be valid. Third, the `strWebDomain` field of that structure must be "https://zoom.us".

Since the program was just moved, she begins by comparing the folder's DLLs with the SDK's `bin` directory, then reviews the `InitParam` values.